A solo developer maintains a recipe-import app on the Claude API and has been tweaking prompts and settings by hand, logging each result in a spreadsheet. The Claude API skill in Claude Code automates that hunt with two commands, run in a fixed order.

First comes `cost-optimize`. It profiles where the app's tokens go and applies the cost levers in order, starting with prompt caching:

```text
/claude-api cost-optimize
```

Next comes `hillclimb`, the search for a cheaper configuration. Run it in the directory that holds the evaluation:

```text
/claude-api hillclimb
```

For the recipe app, the evaluation could be a set of real imports with a check on each parsed result. To trust the search's answer, hold out a split that the search never reads and repeat the baseline before the first change.